**Getting packaged skills and commands to members in Claude for Government**

To make a bundle of skills and commands available in members' Claude Desktop, a Claude for Government administrator needs the plugin's file. The portal shows a preview of the dropped file so it can be checked, and the administrator decides how members will get the plugin before confirming the addition. The entry point for this process is the Add plugins option on the Plugins card.